RFC 3339 with an explicit UTC offset is the format to use for `created_at.*` and `updated_at.*` values in the Claude Platform Compliance API. Both of these qualify:

```text
2024-03-01T00:00:00Z
2024-03-01T00:00:00+00:00
```

A value that cannot be parsed as a date or timestamp gets a 400 `invalid_request_error`. The list of local sessions, which run on users' machines, also refuses a timestamp lacking an offset, with `created_at.gte: Input should have timezone info`.